`LineItem` in the code below is a Pydantic `BaseModel` that describes one repeated record. The parent `Invoice` class refers to it as a list, so structured outputs, the Claude Platform feature for schema-following responses, can capture several items. In the Anthropic Python SDK, `client.messages.parse()` receives only the parent class as `output_format`.

```python
import anthropic
from pydantic import BaseModel

class LineItem(BaseModel):
    description: str
    quantity: float
    unit_price: float

class Invoice(BaseModel):
    line_items: list[LineItem]

client = anthropic.Anthropic()
response = client.messages.parse(
    model="claude-opus-5-6",
    max_tokens=4096,
    output_format=Invoice,
    messages=[{"role": "user", "content": "Extract invoice data from: 2 widgets at $150.00 each, 1 setup fee at $200.00"}],
)
```